Thinking blocks produced by Claude Fable 5.2 or Claude Mythos 5.2 are unreadable to every model released earlier than they were. If a conversation history containing them is replayed to such an earlier model, the Claude API drops the blocks on that request. For prompt caching, a dropped block alters the messages portion from its position onward, and no alternative request form prevents it.